While a long data import runs, Oksana, a platform engineer, keeps typing "check the log again" into her Claude Code session every couple of minutes. She only needs this for the next hour, and she is at her desk anyway.

Claude Code's `/loop` is meant for this kind of quick polling during a session. It runs on her machine, has access to local files such as the import log, and allows a minimum interval of 1 minute. It inherits MCP servers and permission prompts from the session, so the checks use whatever she already has in place there.

The limits are that her machine has to be on and a session has to be open. After a restart, `/loop` is restored on `--resume`, with exceptions. For work that must continue with no session open, a Desktop scheduled task or a cloud task is the better choice.